**I assumed graders were optional, so I wrote a Claude Code plugin eval case with only a prompt.md to watch what Claude does. Why won't it load?**

Graders are required. In `claude plugin eval` (Claude Code v2.1.269 or later), a case with no grader fails to load. A grader is a pass/fail check on what Claude produced, and every case needs at least one.

There are two ways to supply it: a `graders/<name>.md` file inside the case directory, or a `graders:` entry in the case's `case.yaml`. A small file-based example is `graders/criteria.md`, which gives a rubric to a judge model:

```markdown
---
type: llm
---

PASS if <what a correct response contains>.
FAIL if <what a wrong or missing response looks like>.
```